**Q: Last I heard, prompt caching was a direct-API perk. Has that changed? We're evaluating AWS and Microsoft options.**

Claude's prompt caching is not limited to the direct API. The feature, which caches a prompt prefix to cut cost and latency, has stable status on seven platforms:

1. Claude API
2. Claude Platform on AWS
3. Amazon Bedrock
4. Amazon Bedrock (bedrock-runtime)
5. Microsoft Foundry
6. Claude Models on Google Cloud (Anthropic managed)
7. Claude Models on Google Cloud (Google managed)

For your evaluation, that means three stable routes on the AWS side and Microsoft Foundry on the Microsoft side. Both Google Cloud offerings are stable as well if you widen the search.